**I just started a new job and keep hunting for the travel policy and holiday list. Can the UKG Anywhere plugin in Claude answer that kind of thing, or does it only give generic HR advice?**

It answers from your own company's material. The Search Documents skill in UKG Anywhere for Claude, named `search-documents-skill`, handles questions about the user's own company policies, procedures and workplace guidance in UKG. Its answers draw on the company's policies and published documents. Travel and holidays are both among its topics, as are leave and PTO rules, benefits, expenses, onboarding and IT how-to. For a new hire, that means a question about onboarding steps or expense procedures goes to the same skill as the travel policy.